**Q: More cached text should mean more savings, so I put `cache_control` on the very last block, the user's question. Why does nothing ever get read from cache?**

The marker is in the wrong place. Claude API prompt caching derives its key from the exact bytes of the prompt up to the `cache_control` breakpoint. Your breakpoint includes a question that differs on every request, so each request writes its own distinct cache entry, and no later request matches it. You get writes and never a read.

Move the marker back to where the shared material ends, and leave the question without one:

```json
"content": [
  {"type": "text", "text": "<shared context>", "cache_control": {"type": "ephemeral"}},
  {"type": "text", "text": "<varying question>"}
]
```

Now the cached prefix is identical across requests and can be reused.